**Is it safe to mark a remote session as deleted whenever its Compliance API transcript request comes back 404?**

No, since deletion is only one of the causes. `GET /v1/compliance/apps/sessions/remote/{session_id}/messages` answers 404 Not Found in these situations:

- The session's status is `pending`.
- The session doesn't exist, or it has been deleted.
- The session belongs to an organization that your key cannot read.

A 404 alone doesn't show which one applies. Compare it with what you know from the remote session list, whose entries include `status` and `organization_uuid`, before you record a deletion. An Admin API key produces a different error, 403 Forbidden. The endpoint is for Claude Enterprise organizations and takes a Compliance Access Key.